Anthropic gives a cache miss credit on fallback requests from Claude Sonnet 5.6 and Sonnet 5.5. It applies when automatic model switching is on and a safety classifier blocks a request, so that Claude re-runs it on another model in the same chat. The fallback response is still charged separately at the rates of the model that answered, and the credit is there to compensate for the cache miss that the fallback request causes.